**How Claude works out a date 103 days ahead**

Finding the day that falls 103 days from today takes two steps: learning the current date, then adding the duration. In a Claude API application with tools for both steps, the exchange goes as follows:

1. The user asks the question.
2. Claude asks for the current date through a tool use block naming `get_current_datetime`.
3. The server runs that function and replies with its output.
4. Needing more information, Claude asks for `add_duration_to_datetime`.
5. The server runs the second function and replies again.
6. Claude states the answer.

This sequence is an instance of multi-turn tool use.